**The rai and at tools of the MSCI Connector**

The MSCI Connector for Claude ends its tool list with two groups. Four tools have `rai` in their names: `get_rai_catalog`, `get_rai_metadata`, `get_rai_results` and `get_rai_reference_docs`. Three have `at` in their names: `read_at_instruction_guidance`, `get_at_server_info` and `get_at_server_auth`. Six of the seven start with `get`, and `read_at_instruction_guidance` is the only one of the connector's 24 tools that starts with `read`.